To make one domain sign in to Claude through more than one identity provider, an admin of the parent organization picks every provider the domain should use, clears those it should drop, and selects "Save". Group-to-role mapping for the provider follows, under **User provisioning** in the admin settings of each child organization. Such split domains are in beta on Enterprise plans and Claude Platform, for parent organizations enrolled in centralized management. The provider selection opens from the pencil icon in the **SSO sign-in at** column of the **Domains** page.